**Q: I assume I have to install the Financial Analysis plugin by hand in both Excel and PowerPoint, then reconfigure it whenever Anthropic adds a skill?**

Neither step is needed. The Financial Analysis plugin auto-installs on both the Claude for Excel and Claude for PowerPoint add-ins, and new skills added to the plugin become available without any additional setup. The plugin is also a way to get the starter skills for Excel and PowerPoint, the preloaded set of one-click workflows that Anthropic shipped for tasks such as running comparable company analyses in Excel or updating an existing deck with new information in PowerPoint.